**My plugin's database server works fine in Claude Code, so why do people on claude.ai not get it?**

Your plugin probably declares a local stdio MCP server, meaning one launched with a `command` in `.mcp.json`:

```json
{
  "mcpServers": {
    "db": {
      "command": "node",
      "args": ["${CLAUDE_PLUGIN_ROOT}/server.js"]
    }
  }
}
```

That kind of server runs in two places: Claude Code, and a Cowork session that runs on your own machine in the Claude Desktop app. It does not run on claude.ai. If you want claude.ai users to have the tools as well, have the plugin point to a remote server by its `https://` URL. Both claude.ai and Cowork then offer that remote server to the user as a connector.